**Q: I assumed Claude Code has none of the IDE-style navigation I'm used to, like jumping to where a function is defined. Is that right?**

That belief is out of date. Claude Code 2.0.74, released December 19, 2025, added an LSP tool. LSP stands for Language Server Protocol, and the tool was added for code intelligence features. The release named three examples: go-to-definition, find references and hover documentation. Jumping to where a function is defined is the go-to-definition case, and finding the places where it is used is find references. To confirm that your installation is 2.0.74 or later, run `claude --version`.